A developer runs `ant auth login`, which saves the login in a profile, and expects Terraform to manage Claude Platform resources with it. An environment variable exported earlier in the same shell can win over that profile. The beta Anthropic Terraform provider lets either of two variables override a login: `ANTHROPIC_API_KEY` and `ANTHROPIC_AUTH_TOKEN`. If the API key is the one that is set, this command clears it:

```bash
unset ANTHROPIC_API_KEY
```

The same `unset` command with the other name clears the token variable.